A dental clinic's booking assistant asks for free slots through a function that lives on the clinic's own server. Today the calendar database timed out, and the developer needs to tell the agent that the lookup failed, in a way that is tied to that particular call.

Claude Managed Agents (beta) receives the output of such a custom tool as a `user.custom_tool_result` event. Three fields carry the details. `custom_tool_use_id` identifies the tool call being answered, `content` is an array of blocks holding the result, and `is_error` is a boolean that flags failure:

```json
{
  "type": "user.custom_tool_result",
  "custom_tool_use_id": "sevt_abc123",
  "content": [{ "type": "text", "text": "Calendar lookup timed out" }],
  "is_error": true
}
```

A successful lookup has the same shape, with the open slots in `content` and `"is_error": false`. The event cannot be placed in `initial_events` at session creation, which accepts no tool results.